# Design note: who reads each informational field in plugin.json

Several keys in a Claude Code plugin manifest (`.claude-plugin/plugin.json`) inform a reader or a tool rather than define a component. Knowing the audience of each prevents false expectations.

**The editor.** `$schema` is a JSON Schema URL that enables autocomplete. Claude Code ignores it at load time.

**The author's own tooling.** `metadata` is a free-form object, for example `{ "catalogId": "cat-123" }`. Claude Code doesn't read it, so nothing placed there configures the plugin.

**Anthropic's directory.** The plugin's listing draws on five strings. `icon` provides the icon, while `documentationUrl`, `supportUrl`, `privacyPolicyUrl` and `termsOfServiceUrl` provide the documentation, support, privacy policy and terms of service links.

**The validator.** `network` names the hosts the plugin reaches, as in `"network": { "hosts": ["api.example.com"] }`, using `sandbox.network.allowedDomains` syntax. It needs Claude Code v2.1.328 or later. Although it borrows that syntax, it is a declaration only: `claude plugin validate` lists the hosts, and the field doesn't allow or block any host.

**People evaluating the plugin.** `description` briefly explains what the plugin provides, `keywords` holds an array of discovery tags, and `license` carries an SPDX identifier such as `Apache-2.0` or `MIT`. Checking differs among the remaining descriptive fields. The documentation URL in `homepage` must parse as a URL, whereas the source repository URL in `repository` is not validated. An `author` object must contain `name`, and it may add `email` and `url`.

```json
{
  "name": "deploy-tools",
  "author": { "name": "Example Team" },
  "homepage": "https://example.com/docs/deploy-tools",
  "repository": "https://github.com/example/deploy-tools",
  "metadata": { "catalogId": "cat-123" }
}
```